Fatima, a cloud engineer at a film archive, raised her IAM role's maximum session duration, hoping that Claude's credentials would last a full working day. She also considered attaching broad permissions so that the first connection test would pass.

Neither step helps with a Claude Tag AWS role connection, in which Claude signs in to the role with a short-lived identity token. Each sign-in gives Claude temporary credentials that last 1 hour, the AWS default. Claude doesn't ask for a different length, and the role's maximum session duration setting doesn't change this.

As for permissions, the check that verifies the connection needs none at all. Fatima should attach a least-privilege permissions policy covering only the work Claude will do, because Claude calls AWS with whatever permissions the role has.